A startup CTO needs a ballpark monthly figure before a pilot of Claude in the incident channel. Anthropic's oncall-kit gives rough token anchors in `templates/routines.md`:

- A single triage is about 30–100k tokens, and a page-severity one with parallel fan-out can be several times that.
- The weekly handoff is about 50–150k.
- A quiet week costs about one handoff.
- The optional weather status routine is about 2–5k per full cycle and ~0.3k per early exit, and a quiet day is a handful of full cycles.

The kit calls these figures model- and stack-dependent and says to treat them as order-of-magnitude. It tells teams to measure during the pilot, which is what the spend limit is for. The CTO multiplies expected triages by the range, adds the handoffs, converts at his model's current pricing, and replaces the estimate with measured spend once the pilot runs.